**`agent.tool_result`, `agent.mcp_tool_result` and `user.custom_tool_result`**

`agent.tool_result` delivers the result of a built-in tool, one from `agent_toolset_20260401`, in a Claude Managed Agents session. `agent.mcp_tool_result` does the same for an MCP tool. Both are events that the client receives. `user.custom_tool_result` travels the other way: the client sends it, through `POST /v1/sessions/{id}/events`, to provide the result of a custom tool call. The `agent.` and `user.` prefixes reflect which side produces each result event.